**Which Claude models can think between tool calls on Google-managed Google Cloud or Anthropic-hosted Foundry?**

That feature is interleaved thinking: Claude reasons about a tool result before making its next call or answering. Claude Models on Google Cloud (Google managed) and Microsoft Foundry (hosted on Anthropic) share one list of models where it is available, without a beta, through the Messages API:

- Claude Fable 5.2, Claude Fable 5.1 and Claude Fable 5
- Claude Mythos 5.2, Claude Mythos 5.1 and Claude Mythos 5
- Claude Opus 5.6, Claude Opus 5.5, Claude Opus 5, Claude Opus 4.8, Claude Opus 4.7 and Claude Opus 4.6
- Claude Sonnet 5.6, Claude Sonnet 5.5, Claude Sonnet 5 and Claude Sonnet 4.6
- Claude Haiku 5.5

For these models it is part of adaptive thinking and is on by default.